**An empty log after a week of complaints**

Teachers at a secondary school have reported Word errors all week while using Claude for M365. The school's network administrator goes looking for Office's own record of add-in trouble on a staff laptop, finds no events, and suspects something is broken.

An empty record is expected here. The Office Telemetry Log, which can list add-in CPU and runtime error events on Windows, starts out silent: "By default, data collection is disabled in Office," as Microsoft Learn puts it. The administrator must turn on the `EnableLogging` policy first, and events are recorded only from then on, so last week's errors won't appear. After turning it on, she opens this folder:

```text
%localappdata%\Microsoft\Office\16.0\Telemetry
```

For the earlier incidents, Event Viewer and Windows Error Reporting files are the places to look for crashes and hangs.